Generate, store, redirect: those are the jobs triggered by a click on the Claude sign-in button. The back end makes a new random `state`, `nonce` and PKCE code verifier, keeps them with that browser's session, and sends a 302 to `https://auth.claude.com/oauth/authorize` with a query string attached. This is Step 1 of Sign in with Claude, a Claude Platform beta. The Python helper `authorization_request()` ends by handing back everything the step needs (`AUTH` is `"https://auth.claude.com"`), and the redirect target is `request["authorize_url"]`:

```python
return {
    "state": state,
    "nonce": nonce,
    "code_verifier": code_verifier,
    "authorize_url": f"{AUTH}/oauth/authorize?{query}",
}
```